Two charts worry the developer of a pet-sitting marketplace's Claude assistant. One shows the cancellation procedure activating for the right queries less often each month. The other shows the "sitter payouts" and "sitter earnings" procedures taking each other's questions.

Both charts come from evaluations of Agent Skills, the packaged instructions that Claude selects among, and each signal has its own response.

The first is declining trigger accuracy. The action is to update that Skill's description or its instructions. The second is a coexistence conflict, where one Skill degrades another. The action is to consolidate the overlapping Skills or to narrow their descriptions.

The developer rewrites the cancellation Skill's description and tightens the two payment descriptions so that they stop overlapping. Each new version must pass the full evaluation suite before promotion.